**The `efs-2026-10-01` beta value**

`efs-2026-10-01` is the beta value that the Claude API's Create External Storage endpoint (`POST /v1/organizations/external_storage`) requires. That endpoint, which registers a bucket in the organization's own cloud account, is in beta, so every request must carry the value in the `anthropic-beta` header. The `anthropic-version` header is optional on this endpoint.

```bash
curl https://api.anthropic.com/v1/organizations/external_storage \
    -H 'Content-Type: application/json' \
    -H 'anthropic-beta: efs-2026-10-01' \
    -H "Authorization: Bearer $ANTHROPIC_API_KEY" \
    -d '{"provider_config": {"type": "aws", "account_id": "111122223333", "bucket_name": "acme-safety-retention", "region": "us-east-1"}}'
```